**Q: I want my organization's info from the Anthropic API, but I don't have an organization ID to pass in. Where do I find one first?**

You don't need one for this call. In the Anthropic TypeScript SDK, `client.organization.retrieve()` takes no arguments at all, neither an ID nor a parameters object. It calls GET /v1/organizations/me, a fixed path with no ID placeholder, and returns `OrganizationInfo`.

```
client.organization.retrieve() -> OrganizationInfo    // GET /v1/organizations/me
```

One naming detail is easy to miss: the SDK property is singular, `client.organization`, while the URL path uses the plural, `organizations`.